**Q: What actually falls under `program_error`? Trying to write a troubleshooting note for my team.**

In Claude Managed Agents (beta), `program_error` in `result.error.type` means the dynamic workflow failed in one of three ways. Its code failed, it broke a workflow rule that isn't a limit, or it let a failure on one of its threads (or in creating one) end the run.

The third case matters for your note. When the model, an MCP server or credentials fail, a `session.error` appears on the failing thread's stream, and that alone doesn't end the run. If the failure makes a thread fail and the workflow lets that end the run, the result is `program_error`. The type can't separate a code bug from a dependency failure, so tell people to check the run's threads for `session.error`.